**Q: I'm pretty new to Claude and was reading about the Claude 4 Invite Contest. Where did people get the link to invite others, and were they allowed to post it publicly?**

Each participant had a unique referral link, which appeared in an in-app banner in the bottom left corner of Claude. The banner was there on both desktop and mobile.

The link could be sent directly to friends and family, and sharing it on social media was allowed as well. Either way, a click was not enough to count. A participant gained an entry in the drawing for four months of the Max plan only when a unique new user signed up through the link and sent Claude at least one message.